A grateful supporter handed Imani, two weeks into a fundraising job, a coffee shop gift card. She asked her supervisor, Luis, whether she could keep it. Luis had a guess, but he knew the organization had written rules somewhere and did not want to answer from memory.

The Claude Academy tutorial "Hire and onboard a new team member with Claude," which uses Claude Cowork, includes this kind of moment. A newly hired development associate asks if she can keep a donor's gift card, and Claude answers from the handbook. The basis for the reply is the organization's handbook, so what Imani may do depends on what her employer's handbook says. Luis can follow the tutorial's example and have Claude in Claude Cowork answer her policy question from that handbook.